The account ID check protects a logged-in user who adds Sign in with Claude (beta) to their account. Put the account's ID in the form that starts the sign-in, and on submission continue only if it matches the account logged in to this browser's session. Store the session's account ID on your server with `state`, `nonce`, and the code verifier. Before the code exchange in Step 3, confirm that the stored account is still the one logged in. If it isn't, or no one is logged in, redirect to an error page and don't exchange the code.